**Reaching Sonnet 4.6 `max` intelligence on the newer model**

An application that relied on Claude Sonnet 4.6 at its `max` effort can expect roughly comparable intelligence from Claude Sonnet 5 without selecting the top level. Similarly, what Sonnet 4.6 delivered at its default of `high` lines up approximately with Sonnet 5 at `medium`. These are rough equivalences, not exact ones. The Sonnet 5 level that corresponds to the old `max` is `high`, which is also the default of its effort parameter.